Membership in a Claude Console organization with existing access to self-hosted Claude Managed Agents means your next step is to sign in at platform.claude.com and switch to that organization. Without such a membership, access has to be requested first. The people to contact with that request are your Anthropic account team.